Producers at a documentary film company do their research in Claude Enterprise, and a developer has been asking each of them to paste conversations and attachments into a shared folder by hand.

Claude's Compliance API can read that material directly, using a Compliance Access Key that carries the `read:compliance_user_data` scope (a scope is a permission chosen when the key is created). It grants reading user chats, messages, files and projects, along with session metadata and transcripts from apps such as Cowork and Claude Code. Organization users, user preferences and group members are also covered.

The reach is wide. A key with this scope can read every chat, file, project and session transcript in every organization the key covers, including content the primary owner has not seen. It should be handled like a production database credential: kept in a secrets manager, never in source control or SIEM forwarder configuration.